**Q: Writing internal guidelines for developers who use Claude Code via Microsoft Foundry. What should the line about protected health information say?**

It should say that protected health information (PHI) must be kept out of Claude Code sessions that go through Microsoft Foundry. The reason is scope: HIPAA readiness, the arrangement Anthropic offers to organizations that handle PHI, doesn't cover Claude Code on Foundry.

It helps to add that the rule holds even when the organization meets the HIPAA readiness requirements for Claude in Microsoft Foundry. Those are a Business Associate Agreement (BAA) with Anthropic, the HIPAA configuration on the Azure subscription, and a BAA with Microsoft for deployments hosted on Azure. Claude Code isn't the only exclusion, so anyone sending PHI through Foundry should first check what else HIPAA readiness leaves out.